After a few weeks with Anthropic's desktop agent, an HR operations manager finds it capable but generic. It does not follow her department's routines or reach the systems her team relies on, and she asks how to make it fit her function.

Out of the box, Claude Cowork is a generalist. Plugins are what turn it into a specialist for a given function.

A Claude Cowork plugin bundles three things. Skills are encoded workflows, kept in markdown files, that tell Claude how a team does something. Subagents are autonomous workflows that Claude runs end to end without the user watching. Connectors are two-way integrations that let Claude read from and write to the systems a team already uses. For the manager, a plugin would put her team's procedures in skills, its hands-off workflows in subagents, and its system access in connectors.